**Choosing an entry point: Messages API, Claude Managed Agents or Claude Code on Google Cloud**

Claude Models on Google Cloud (Anthropic managed) is the Claude API run by Anthropic and reached through your Google Cloud project. It supports the Messages API, the Models API, Claude Managed Agents and Claude Code. The features you need can point to a starting place.

**Start with the Messages API** when your work centers on content and volume. Inputs are covered by the Files API, PDF support, vision (images) and multilingual support. Citations and search results are available, as are batch processing, token counting and Agent Skills, both custom and pre-built. For operations there are data residency, SDK middleware and OpenTelemetry, with API tracing and SDK tracing.

**Start with Claude Managed Agents** when you want sessions, sandboxes or scheduled work. Beyond sessions, its features here are beta: agent configurations, async tools, cloud and self-hosted sandboxes, event deltas, GitHub access, memory stores, multiagent orchestration (dynamic workflows and session threads), outcomes, permission policies, scheduled deployments, session budgets and vaults. Anyone planning self-hosted sandboxes should first read what "Features not supported" says about memory stores and workers.

**Use Claude Code** with your Google Cloud project by following its own setup and feature availability guide for this offering.

The first two choices overlap. Certain Messages API features, such as the Files API and the beta MCP connector, work with Managed Agents as well.

Whichever you pick, look at the **Availability** section of a feature's page for model support. When a feature is listed neither as supported nor as unsupported, your Anthropic account representative can tell you whether it's available.